### Host settings on a machine with no admin policy

Where administrators haven't deployed any managed tier, the managed settings that an embedding host passes to Claude Code, whether from the Agent SDK or an IDE extension, become the sole managed tier for the session. Claude Code continues to run them through its filter. Since there is no admin policy to weigh them against, the key that normally chooses whether host settings apply, `parentSettingsBehavior`, has no effect here.